A newsletter tool drafts industry briefings, and its editor wants coverage of events from August and September 2026. The developer assumed that Claude Fable 5.2, released in November 2026, would know about them from training.

The date that matters is the reliable knowledge cutoff, the date through which a model's knowledge is most extensive and reliable. For Claude Fable 5.2 it is June 2026, and its training data cutoff is also June 2026. The lineup compares like this:

| Model | Reliable knowledge cutoff |
| :-- | :-- |
| Claude Fable 5.2 | June 2026 |
| Claude Opus 5.6 | October 2026 |
| Claude Sonnet 5.6 | October 2026 |
| Claude Haiku 5.5 | June 2026 |

Late-summer events fall after the Claude Fable 5.2 cutoffs, so the developer can supply the articles in the prompt. Alternatively, Claude Opus 5.6 and Claude Sonnet 5.6 have cutoffs that extend past those months.